**Starting over at the top of a channel**

Fatima coordinates events. Her team has asked Claude many quick questions in the main flow of `#events`, and the spring conference those questions concerned is over. She wants the next round of top-level questions handled by a new session.

In Claude Tag, a Slack channel where Claude works outside threads has one session of its own. That channel session reads top-level messages, handles top-level @-mentions, and carries context from one ask to the next. The command that replaces it is:

```
!restart
```

Placement matters. Used at the channel's top level, `!restart` replaces the channel's session. That session is separate from the sessions bound to individual threads, so Fatima uses the command in the main channel flow, where the channel session operates.